**`toolset_name`: present on the call, echoed on the result**

`toolset_name` takes the value `"computer"` or `"browser"` and is carried by Claude API `tool_use` blocks that call a member of the computer use or browser use toolset. The block's `name` gives the member, for example `screenshot` or `navigate`, and dispatch logic should read both fields. The answering block repeats the value:

```json
{
  "type": "tool_result",
  "tool_use_id": "toolu_01A09q90qw90lq917835lq9",
  "toolset_name": "browser"
}
```

A member result without `toolset_name` is rejected.